# Questions and Answers About the `/onboarding` Plan

These answers concern the `/onboarding` skill in the HR plugin that Anthropic publishes in the GitHub repository anthropics/knowledge-work-plugins.

**What does the finished plan look like?**
It is a Markdown document whose header gives the new hire's name, role, start date, team and manager. Below the header come Pre-Start (Before Day 1), Day 1, Week 1, 30-Day Goals, 60-Day Goals, 90-Day Goals, Key Contacts and Tools Access Needed.

**How does a new hire know whom to ask for help?**
The Key Contacts section matches four people to their subjects:

```markdown
### Key Contacts
| Person | Role | For What |
|---|---|---|
| [Manager] | Manager | Day-to-day guidance |
| [Buddy] | Onboarding Buddy | Questions, culture, navigation |
| [IT Contact] | IT | Tool access, equipment |
| [HR Contact] | HR | Benefits, policies |
```

An equipment problem goes to IT, while a question about benefits goes to HR.

**Why is there a buddy when the plan already lists a manager?**
The skill recommends assigning an onboarding buddy on the grounds that a go-to person other than the manager makes a huge difference.

**Can the plan build on a checklist that the team already has?**
It can when a knowledge base connector is connected. A connector links Claude to one of the team's tools. With a knowledge base available, the skill directs Claude to pull the team's existing onboarding checklist and customize it, and to link relevant onboarding docs, team wikis and runbooks.

**Does the skill put anything on calendars?**
If a calendar connector is connected, Claude is told to create the Day 1 calendar events and the Week 1 meeting invites automatically.